**Q: Team plan member here. My understanding is that an owner has to switch on Gmail before I can get Claude to open email attachments. Correct?**

Correct. On Claude's Team and Enterprise plans, an Owner or Primary Owner enables the Gmail connector first. Until that happens, you can't have Claude download a file attached to one of your emails, such as a PDF or Office file, and work with it.

Once the connector is enabled, you connect Gmail on the Connectors page in Claude and ask about an attachment. In chat, code execution and file creation need to be on too. Opening attachments still isn't available in every organization, or when your organization sets reading email to need approval or blocks it.